# Support ticket: keeping features while changing Claude models on Amazon Bedrock

**Customer.** We run Claude Mythos 5.1 on Claude in Amazon Bedrock, with per-message `effort` (set in a system message's `output_config`) and thinking block-binding controls. We plan to move to Claude Mythos 5.2 through the InvokeModel API. What changes?

**Response.** Four things need attention.

1. *Move the client and the model together.* InvokeModel supports per-message `effort` (beta) on Claude Opus 5.5, Opus 5.6, Sonnet 5.6, Fable 5.1, Fable 5.2 and Mythos 5.2. Mythos 5.1 is not among them; it has the feature on Claude in Amazon Bedrock, alongside Opus 5.5 and Fable 5.1.

2. *Put beta values in the body.* The block-binding controls (`thinking.block_binding` and `input_transformations`) use the `anthropic-beta` header on Claude in Amazon Bedrock, as they do on Vertex AI. InvokeModel reads both of your values from a body field:

```json
{
  "anthropic_beta": [
    "mid-conversation-output-config-2026-07-01",
    "thinking-binding-controls-2026-08-01"
  ]
}
```

   The binding beta has the same name on the Claude API, Claude Platform on AWS, Bedrock and Vertex AI. Wherever the header is rejected, fall back to strip-and-retry.

3. *Review code that edits earlier turns.* The history-editing enforcement tied to thinking block binding applies to every account on Claude Mythos 5.2. The same holds for Claude Opus 5.6, Sonnet 5.6 and Fable 5.2.

4. *Know the limits of each Bedrock API.* InvokeModel accepts mid-conversation system messages on fewer models, excluding ARN-versioned models and older Mythos models. Converse accepts none, so it is no alternative. If you later want mid-conversation tool changes, the docs say they do not work through InvokeModel.